**Will my long documents fit? Need Claude context window sizes.**

Context windows for all Claude models are on the Models Overview page of the Claude Platform docs:

```bash
curl https://platform.claude.com/docs/en/about-claude/models/overview.md
```

That command returns Markdown, as docs URLs ending in `.md` do. Three other things sit on the same page for every Claude model: the current model ID, the pricing and the comparative latency, meaning how the models' speed compares. One fetch therefore lets you shortlist the models whose context window suits your documents, weigh them on price and speed, and copy the current ID of the one that you pick.